`description` is one of the two YAML frontmatter fields, alongside `name`, in the `SKILL.md` file of a custom Agent Skill for the Claude API. Three requirements apply to it. The value must not be empty, it may be at most 1,024 characters long, and it must contain no XML tags.